**Q: Zoom Windows Meeting SDK breakout rooms: how are permissions organized? One role per user?**

Permissions are organized by role, but a user is not limited to one. In the Zoom Windows Meeting SDK, breakout room functionality is controlled by five distinct roles, and each role has its own interface:

| Role | Interface |
|---|---|
| Data | `IBOData` |
| Admin | `IBOAdmin` |
| Creator | `IBOCreator` |
| Assistant | `IBOAssistant` |
| Attendee | `IBOAttendee` |

A user can have multiple roles simultaneously. The breakout rooms guide in the partner-built Zoom plugin, from Anthropic's `knowledge-work-plugins` repository, gives the host as an example: a host typically holds Creator, Admin and Data together. The guide's sample listener accordingly keeps a separate stored pointer for each of the five interfaces.